**Our platform team already owns every internal tool we build. How do we make Claude Enterprise skills go through them too?**

Choose the "Centralized" posture: Skill sharing off, Publishing set to "Off", and Owner provisioning as the only distribution route. Owner provisioning means an Owner uploads a skill and it appears in every member's skills list. A staffed team builds and vets all customizations, and members install from what has been published to the organization.

This suits companies like yours, where a central team already controls how internally built tools get made and scaled. You gain the assurance that everything in use meets your standards, and you pay for it with slower spread.